**Q: Claude API dream came back `failed`. Where's the detail?**

In the beta Dreams API, the failure detail for a dream whose `status` is `failed` is given by `BetaDreamErrorObject`. A dream is an asynchronous job that uses past sessions to produce a reorganized version of a memory store, and `failed` is one of its final statuses, so it doesn't change again.

The name is close to another type, `BetaDreamingErrorObject`. That one is a union of error types such as `BetaInvalidRequestErrorObject`, `BetaRateLimitErrorObject`, and `BetaTargetStoreHeldErrorObject`. For the detail on a dream that ended in `failed`, the type to look for is `BetaDreamErrorObject`.